**Writing the text that users see when Inference hooks block them**

When an AI security server denies a request or a file in a Claude Enterprise organization that enforces Inference hooks verdicts, the end user gets an error built from up to two parts. The server supplies `deny_reason` for that request, if it sends one. The organization supplies the **Custom blocked prompt message** on the Inference hooks settings page. The reason comes first, then a blank line, then the appended text:

```
This prompt matched rule 12.

Ask the IT help desk to review the block or grant an exception.
```

Here the first line is the `deny_reason`, and the last line is the custom message.

There are three ways to set the appended part:

| Setting | What follows the `deny_reason` |
| --- | --- |
| Custom text, 500 characters at most | Your text |
| No custom text configured | A built-in default that sends the user to their administrators |
| Appended message switched off | Nothing; the user sees only the `deny_reason` |

Because the reason varies by request and the custom text is set once, use the custom text for what stays the same: who to contact, or where to request an exception. Leaving the field blank doesn't silence the message. To remove it, switch it off.

To gauge how often the server denies, look at **Block rate** in the endpoint health area of the same page. It gives denials as a share of the server's verdicts, and it is shown while the rollout percentage is below 100. The area also lists **Endpoint status**, **Failures per minute**, **Circuit breaker tripped** and **Recent errors**.